**When to resend in scope and when to give up the token**

A request that tries to resume a Claude turn from outside its token's scope can be repeated from within that scope. An expired token, or one that the API can't use, calls for continuing without a token, where the choices are to retry an earlier resuming request, start again, or ask Claude to continue. All three causes produce the same 400 code in Claude Platform's Resumable Messages beta: `resumption_token_unusable`.